**Three Claude tabs replaced by one page**

Three separate tabs have become one page for Claude users on Free, Pro, Max, and Ultra plans. Skills, Connectors, and Plugins each had a tab of their own before this change, which Anthropic announced in its changelog. Their replacement keeps the name of one of the former tabs and is called the Plugins page.